A lab's Linux workstations were imaged months ago with the terminal coding tool already installed. Before the research computing administrator points them at the agency's sign-in, she wonders whether those older copies will do.

Connecting the Claude Code command-line tool to Claude for Government, where it is in early access, requires Claude Code 2.1.336 or later. She can check each workstation from a terminal:

```bash
claude --version
```

A result of 2.1.336 or higher meets the requirement. Anything lower has to be brought up to date before this setup is used on that machine. The same minimum applies on macOS and Windows devices. It is worth checking during rollout, because the required managed settings for Claude for Government keep Claude Code's update checks off from the first launch.